Adaptive thinking is the thinking mode recommended for Claude 4.6+ models on the Claude API. Under this mode, Claude itself determines dynamically whether a request calls for thinking and how much thinking to do, instead of working within a token budget fixed by the developer. The recommendation covers Fable and Mythos 5, 5.1 and 5.2, Opus 4.6 and later, and Sonnet 4.6 and later. In the Claude Java SDK, the mode is represented by the `ThinkingConfigAdaptive` class.